Will anyone run this eval a second time? For a Claude app the answer is yes whenever a later model is to be tested, a future quarter's traffic is to be checked, or a rewritten prompt needs measuring, and those reruns are where an eval's value lies. A yes argues for putting the eval in the repository. A no, meaning a single-use measurement with no repeat planned, matches the "Don't commit" option in the claude-api skill's `/claude-api build-eval` workflow.